A fencing contractor keeps losing bids and has no idea how far off her prices were, because she never wrote down what happened after each quote went out.

The gotchas file of the proposal-builder skill in Anthropic's Small Business plugin treats sending a proposal and moving on as a mistake. Claude is told to record each outcome as won, lost or no response, with the final price and the reason when it is known. Won proposals become comparables for later quotes. The file considers lost ones more valuable still, and notes that nothing else in the plugin captures them. Its example entry:

```
Ridgeline — lost. USD 18,650. Dana said a competitor came in at USD 16,000.
Our per-unit was USD 3,550; theirs implies about USD 3,050.
```

According to the file, a record like this sharpens every future quote in that category, and the owner would never have written it down themselves.